**Deleted versus kept: idle sessions after Suspend session deletion ends in Claude Desktop**

Anthropic's Claude changelog deprecated Suspend session deletion (`sessionRetentionHold`) on November 3, 2026, with December 17, 2026, as the day it stops working in Claude Desktop on third-party clouds. Starting at 12 pm PT that day, version 4.16336.0 and later ignore the setting and the admin's retention periods take effect. Where an admin has not acted in time, the idle sessions that the setting had kept are deleted for good.

What is removed along with a session depends on the kind of session:

| Kind of idle session | Deleted along with it |
|---|---|
| Chat | Its files |
| Cowork task | Its uploads and outputs |
| Code session | Its conversation |

Three things stay:

- Uncommitted work in a chosen folder
- Projects
- Memory

Comparing the two lists shows that a deleted Code session takes its conversation with it, while uncommitted work in a chosen folder remains. A deleted chat takes its files, and a deleted Cowork task takes both what was uploaded to it and what it produced, but projects and memory are on the list of things that stay.

None of this is announced to the people using the app. The changelog says plainly, "Users see no warning in the app."